`MCPClient` is the class at the center of `client.rb` in the Ruby Model Context Protocol (MCP) client tutorial. Four `require` lines precede it, and its `initialize` method sets three instance variables to `nil`: `@mcp_client`, `@transport` and `@anthropic_client`. With its constants left out, the skeleton looks like this:

```ruby
require "anthropic"
require "dotenv/load"
require "json"
require "mcp"

class MCPClient
  def initialize
    @mcp_client = nil
    @transport = nil
    @anthropic_client = nil
  end

  # methods will go here
end
```